**I asked for a contract summary to post to "everyone" and got asked about privilege. Why?**

That is the destination check in the stakeholder-summary skill of the commercial-legal plugin, from Anthropic's claude-for-legal repository. Before producing output, the skill has Claude look at where the summary is headed. If you name a destination, such as a channel, a distribution list, a counterparty or "everyone", Claude is told to ask whether it falls inside the privilege circle, meaning the set of recipients who can receive the document without losing its legal protection. According to the skill, several destinations waive that protection: public channels, company-wide lists, the counterparty or opposing counsel, vendors, and clients in the case of work product.